# Reading a Bundle Object from the Claude Tag API

Two read calls expose Bundles, the named sets of access that Claude Tag attaches to Slack channels and workspaces. Both are part of the beta Claude Tag API for Claude Enterprise organizations, and both need an Enterprise Admin API key in `ANTHROPIC_API_KEY` with the `read:claude_tag` scope. The `write:claude_tag` scope is for making changes.

The list call returns a page shaped like this:

```json
{
  "data": [
    {
      "type": "bundle",
      "id": "capp_011CZkZjLP1cWxj5EtMmdgbq",
      "display_name": "Support tools",
      "description": "Issue tracker and the support runbooks repository.",
      "instructions": "Check the support runbooks before you answer a customer question.",
      "created_at": "2026-09-12T08:15:30Z",
      "updated_at": "2026-09-30T13:02:47Z"
    }
  ],
  "next_page": null
}
```

At the top level, `data` holds the Bundles, newest first, and `next_page` is the pagination field. Within each object, `type` is `"bundle"`, and `id` carries the `capp_` prefix that marks a Bundle ID. The remaining fields are `display_name`, `description`, `instructions`, `created_at`, and `updated_at`.

In the Python SDK, a plain loop over the list result fetches further pages automatically when they are needed. If you already know the ID, skip the list and call `retrieve`:

```python
import anthropic

client = anthropic.Anthropic()

# Every Bundle in the organization
for bundle in client.beta.organization.claude_tag.bundles.list():
    print(f"{bundle.id}: {bundle.display_name}")

# One Bundle, by ID
bundle = client.beta.organization.claude_tag.bundles.retrieve(
    "capp_011CZkZjLP1cWxj5EtMmdgbq"
)
print(bundle.display_name)
```

Use `list` to discover an ID, and use `retrieve` once the ID is stored in your configuration.